**My linter finished clean. What do I post so the managed agent that asked for it sees the outcome?**

Post a `user.custom_tool_result` event to the session. With Claude Managed Agents (beta), a custom tool is one that your client executes: the agent calls it, and once the call is allowed, you run the tool and send back what it produced. Identify the call with `custom_tool_use_id`, which takes a `sevt_`-prefixed event ID, and put the output in `content` blocks.

```bash
curl -X POST https://api.anthropic.com/v1/sessions/$SESSION_ID/events \
  -H "Content-Type: application/json" \
  -H "x-api-key: $ANTHROPIC_API_KEY" \
  -H "anthropic-version: 2026-10-21" \
  -H "anthropic-beta: managed-agents-2026-04-01" \
  -d '{
    "events": [
      {
        "type": "user.custom_tool_result",
        "custom_tool_use_id": "sevt_abc123",
        "content": [{ "type": "text", "text": "No linting errors found." }]
      }
    ]
  }'
```

Check that the call is allowed before you run anything.